Quarterly tidy-ups are a habit at a company that makes climbing-gym membership software. This quarter's checklist says "remove assistants that look idle," and the developer assigned to it can't find a way to delete one. He does find an archive call and assumes it works like a recycle bin.

Agents in Claude Managed Agents, the stored configurations that sessions reference, have no delete operation. Their final lifecycle state is archived, reached with:

```
POST /v1/agents/{id}/archive
```

There is no unarchive. The agent becomes read-only, and although existing sessions continue to run, new sessions cannot reference it. If one of those quiet-looking assistants handles seasonal sign-ups in production, archiving it ends its use for good. Never archive a production agent as routine cleanup; the call fits only an agent that no future session will need.